**A friend told me Anthropic claimed that people with zero coding background were shipping real apps. Did it actually say that?**

Yes. In its May 14, 2026 article introducing "The founder's playbook: Building an AI-native startup," Anthropic said that "AI is reshaping how startups are being built." It described founders who had never written a line of code before doing three things: shipping production applications, reaching revenue before scaling headcount, and building tools to automate their most tedious workflows. This was Anthropic's own description of what founders were doing as of May 2026, and it opened the article as the background for the playbook.